A security vendor is building one screening service to sell to several companies whose employees use Claude. Its first draft assumes every customer sends the same kinds of message, crashes on unknown ones, and runs slow lookups before answering.

Each of those choices conflicts with how Inference hooks work. In this Claude Enterprise feature, Anthropic posts frames (JSON request bodies) to an AI security server and gets allow or deny verdicts. For every frame, Anthropic waits until the server responds or the verdict timeout elapses, so time spent on lookups is time Anthropic spends waiting.

An organization can also receive some frame kinds and not others. The logic shouldn't assume that `"prompt"`, `"tool_call"`, and `"file"` frames all arrive. The vendor should dispatch on the top-level `type` field and handle an unrecognized value gracefully.